Picture a travel-booking assistant that must answer in Spanish even when a traveler pastes an English confirmation email ten messages into the chat. With no explicit instruction, Claude infers its reply language from the conversation, and a production application should not depend on that inference. What the assistant needs is a target language that is named outright and holds steady on each turn. With the Claude API, the most reliable place for that instruction is the system prompt.